**Q: I manage several engineering teams that use Claude Code, and I'd love one place to see who's using how much, and maybe give each team a budget. Is there a standard way to do that?**

What you're describing is an LLM gateway: a service placed between Claude Code and the cloud provider that takes care of authentication and routing. It fits an organization that needs any of these:

- centralized usage tracking across teams
- custom rate limiting or budgets
- centralized authentication management

Your two goals match the first two items. You point Claude Code at the gateway with a base URL environment variable such as `ANTHROPIC_BASE_URL`. One caveat applies if your organization uses customer-managed encryption keys (CMEK): on sessions routed through a gateway, CMEK doesn't apply to Claude Code's operational telemetry.